A site reliability engineer is tracing why Claude's sessions in Slack run in a particular environment. The trail points to a parent channel, and he wants its identifier, but he cannot guess what the field is called.

The Anthropic Terraform provider, in public beta, exposes it through the `anthropic_beta_claude_tag_slack_workspace` data source, whose `sources` block names the settings level each value comes from. The level is `slack_parent_channel`. It holds one read-only string, `slack_channel_id`, which here is the parent channel's identifier and starts with `slch_`. The field name is the same one used for an ordinary channel, so the enclosing block is what marks it as the parent.

This shape appears under `sources.environment_id`, `sources.guest_policy` and `sources.instructions`. For his question he reads `sources.environment_id.slack_parent_channel.slack_channel_id`. The setting `environment_id` itself is the environment Claude's sessions run in, or a self-hosted runner pool.